**`${user_config.*}` stopped working in my plugin hook**

*My Claude Code plugin has a hook whose one-line `command` string includes `${user_config.webhook_url}`. It worked for months, and now it errors out. What changed?*

Before v2.1.207, shell-form plugin hook commands (those with no `args` list) also substituted `${user_config.*}` values. Substitution now happens in exec form only, and a shell-form plugin hook whose `command` references `${user_config.*}` fails with an error instead of running.

Setting `args` switches the hook to exec form. There, the value is substituted into `command` and into each `args` element as a plain string, so no shell re-parses it:

```json
{
  "type": "command",
  "command": "node",
  "args": ["${CLAUDE_PLUGIN_ROOT}/scripts/notify.js", "${user_config.webhook_url}"]
}
```

To stay in shell form, read the `$CLAUDE_PLUGIN_OPTION_WEBHOOK_URL` environment variable instead.